Marisol works in the central IT office of a state agency that runs Claude for Government across six departments, each set up as its own organization. Every quarter she asks each department lead for numbers and pastes them into one spreadsheet by hand.

The **Analytics** page in the tenant admin portal replaces that routine. It is in beta, and it shows usage and estimated spend across the whole tenant, broken down by organization, member, product, or model. The figures can be downloaded as CSV files. The page is built for tenant administrators like Marisol, who report across the organizations in their tenant.

Her colleague Dev manages only the transportation department's organization. For a single organization, he should use the Analytics page in the organization admin portal instead.